Sam maintains an open-source library and has had `DO_NOT_TRACK` in his shell profile for years. He wants to follow a local Claude Code session from his phone and wonders whether that variable has to go first.

Usually it can stay. Claude Code Remote Control connects the Claude mobile app or claude.ai/code to a session on his machine, and it stays available if only `DISABLE_TELEMETRY` or `DO_NOT_TRACK` is set. The exception is an organization that requires Trusted Devices; in that case he must unset the variable to use Remote Control.

The version matters too. Using Remote Control with either variable set requires Claude Code v2.1.283 or later, or v2.1.304 or later in the Claude Desktop app. Two other variables are stricter: `CLAUDE_CODE_DISABLE_NONESSENTIAL_TRAFFIC` and `CLAUDE_CODE_DISABLE_FEATURE_FLAGS` make Remote Control unavailable until they are unset.